**Finding where the cursor is with the Claude beta Messages API**

Getting the cursor's current location as an (x, y) pixel coordinate is the job of one tool in the computer toolset of the Claude beta Messages API. Its calls can be recognized by a `name` of `"cursor_position"` and a `toolset_name` of `"computer"` in a block of type `"tool_use"`, which also holds an `id` and an `input`. That block's type name is `BetaComputerCursorPositionToolUseBlock`. The `id` below is a placeholder.

```json
{
  "type": "tool_use",
  "id": "TOOL_USE_ID",
  "input": {},
  "name": "cursor_position",
  "toolset_name": "computer"
}
```